Now and then a ferry operator's agent ends up with a "reserve deck space" function executed for a request that had already been answered. The Rust loop remembers nothing between events, so it cannot tell.

With custom tools on Claude Managed Agents (beta), the client needs two collections. A `HashMap` keyed by `call.id` holds calls you approved that are waiting for the server to echo the confirmation. A `HashSet` holds the IDs of calls that already have a result. The set matters because the server's result can arrive before the call itself.

```rust
let mut approved = std::collections::HashMap::new();
let mut closed = std::collections::HashSet::new();

// In the match; Event is BetaManagedAgentsStreamSessionEvents
Event::AgentCustomToolUse(call) if closed.contains(&call.id) => {}
Event::UserCustomToolResult(result) => {
    approved.remove(&result.custom_tool_use_id);
    closed.insert(result.custom_tool_use_id);
}
```

Place the guarded `AgentCustomToolUse` arm above the arm that runs tools, so that a closed call is skipped. Removing the ID from `approved` stops a later echo from running it.